Trace format problems, such as those that make tool calls appear as raw JSON in a transcript, can be investigated without producing `report.html`. The full eval report builder in the claude-api skill has an option that lints the traces and skips rendering. That option is `--check`, placed after the flow argument:

```bash
R="<base directory>/shared/evals/report"
node "$R/build-report.mjs" .claude/hillclimb/<flow>/ --check
```